`client.beta().organization().claude_code().managed_settings()` is the entry point to an organization's Claude Code managed settings in the Anthropic Rust SDK. It is part of the beta namespace and leads to three sub-resources: `configuration()`, `rbac_groups()` and `rbac_group_default()`, where RBAC stands for role-based access control. The endpoints of all three sit under `/v1/organizations/claude_code/managed_settings/`.

```rust
client.beta().organization().claude_code().managed_settings().configuration()
client.beta().organization().claude_code().managed_settings().rbac_groups()
client.beta().organization().claude_code().managed_settings().rbac_group_default()
```